**Decision guide: which `product` value holds the usage you want?**

In the legacy Claude Enterprise report `GET /v1/organizations/analytics/user_usage_report` (`read:analytics` scope), the `product` field names the surface that produced a row's usage. It is null unless the request includes `group_by[]=product`, and it can remain null when usage cannot be attributed to a known surface. Some unattributed usage is reported as "other".

Values include `chat`, `claude_code`, `cowork`, `office_agent`, `claude_in_chrome`, `claude_design`, `claude-tag`, `chat_cowork_unified`, `claude_meetings`, `science` and `cc_security_autopatch`.

- **For Slack usage,** look at `claude-tag`, which is Claude Tag, the Claude product in Slack.
- **For Claude Security,** `cc_security_autopatch` marks work that it runs for the organization.
- **For chat or Cowork,** ask whether the member has Chat and Cowork unified turned on. That is Cowork's features inside claude.ai chat. If so, the member's chat and Cowork usage appears as `chat_cowork_unified` instead of `chat` or `cowork`. The value works as a filter only where Chat and Cowork unified is available.
- **For Claude Meetings,** ask who the work ran for. `claude_meetings` is work run for the organization rather than for a user account. Part of that work lands under `claude_code`, including work from before the organization's reports began to show `claude_meetings`. Other usage, such as Claude using a member's connectors in a meeting, counts as that member's own and is not under `claude_meetings`.
- **For Claude Science,** start with `science`, but use of the Claude Science plugin in chat and Cowork can be reported under `chat`, `cowork` or `chat_cowork_unified`.

This report includes only usage attributed to a user account. To see all usage by product, call `GET /v1/organizations/analytics/usage_report` with `group_by[]=product`. New integrations should use `GET /v1/organizations/analytics/usage`.